Optiver compared two Claude Opus models on the 88-question exam it gives trading interns, run without tools. Claude Opus 5.5 at medium effort scored 75.7%, against 75.0% for Claude Opus 5 at extra-high effort. Opus 5.5 used 53% fewer output tokens, matching the older model's extra-high score at a lower effort setting for about half the reasoning budget. Effort controls how much a model reasons before answering.